**Q: We track bugs in Jira. Can I show whether they get closed faster when someone used Claude Code?**

The Claude Code ROI guide in Anthropic's claude-code-monitoring-guide repository sketches this as an MTTR (mean time to resolution) comparison. Its pseudocode joins Jira bug-resolution data with Claude Code usage. Usage counts as bug work when `claude_code.user_prompt` contains "bug" or "fix", or when the session's issue ID matches the bug data.

```
bugData = loadFromJira("bugs_resolved.csv")
claudeUsageForBugs = filter(
  claude_code.user_prompt contains "bug" OR 
  claude_code.user_prompt contains "fix" OR
  claude_code.session metadata.issue_id in bugData.issueIds,
  group by (developerId, issue_id)
)
mttrWithClaude = avg(bugData.resolutionTime where bugData.issueId in claudeUsageForBugs.issue_id)
mttrWithoutClaude = avg(bugData.resolutionTime where bugData.issueId not in claudeUsageForBugs.issue_id)
improvementRatio = mttrWithoutClaude / mttrWithClaude
```

The improvement ratio is MTTR without Claude divided by MTTR with Claude, so a value above 1 means the Claude-assisted bugs were resolved faster on average.